**How to pilot AI alert triage, following Anthropic's Zero Trust for AI agents guide**

The goal set by Anthropic's Zero Trust for AI agents guide is an automated first-pass investigation of every inbound alert before it reaches a person. The work is done by a triage agent, which has read-only access to your SIEM (security information and event management system) and a well-scoped set of query tools, and which can steer analyst attention to the alerts that most need human judgement. The guide recommends getting there gradually.

1. Choose one noisy rule whose false positive rate is known to be high.
2. Wire a frontier model into that rule's alert stream, giving it read-only access to the underlying data.
3. Have the model produce a structured disposition each time the rule fires.
4. Measure its agreement with a human reviewer for two weeks.
5. Move on to the next rule if the agreement rate is tolerable.

The guide adds a warning: "Do not try to automate the whole queue at once."

An agent working for the defense is still subject to Zero Trust. The guide says organizations should not blindly trust defensive automation any more than other autonomous systems, and it names three principles for defensive agents: verified integrity, limited blast radius and clear escalation paths. An attacker who compromises a defensive agent gains powerful capabilities, so such agents should run in hardened environments with strong integrity verification. Even trusted ones should have least privilege, and any automated response capability should be scoped to specific actions with clear boundaries. Log, trace and review what the agent does, as you would any other agent activity; the guide says this ensures accountability and lets defensive capabilities improve over time.